**Q: Been hunting for the EFS matching script and can't find it. Where does it come from, and where does the match actually run?**

Ask your Anthropic account team. They supply both the Enterprise Frontier Safeguards (EFS) matching script and its instructions. The script compares a customer against Anthropic's eligibility list.

You have two ways to do the match: run the script, or apply the rules from its instructions with your own tools. In both cases it happens on your platform's systems. The check sends Anthropic neither your customer list nor the name of any customer. If Anthropic told you that your customers apply directly, you don't need the script or the list.